**Q: After Claude zooms in, I've been mapping its next click relative to the zoomed image. Clicks land in the wrong place. What coordinate system does computer use have?**

Remove that mapping. In Claude's `computer_toolset_20260801` toolset, coordinates always refer to the pixel space of the full-display screenshots your application returns, with the origin in the top-left corner. That covers `coordinate`, `start_coordinate`, `region`, and the position that `cursor_position` reports. A `zoom` call, which returns a full-resolution view of one region, changes nothing: later coordinates are never relative to the zoomed image.

One conversion may still be needed. If you shrink screenshots before returning them, scale Claude's coordinates back up before applying them to the real display. With screenshots at half the display's width and height, for instance, `[500, 300]` becomes `[1000, 600]`.